**Design note: readable labels for organization setting changes**

Our internal admin page shows setting changes from the Claude Compliance API. It reads `GET /v1/compliance/activities`, takes the `updates` array of each `ClaudeOrganizationSettingsUpdated` activity, and displays a label in place of each entry's `type`. This iteration adds eight labels, stored in a Python dictionary.

```python
LABELS = {
    "artifact_type_slides_enabled": "Create Slides",
    "artifact_type_design_enabled": "Create Design (Artifact type)",
    "artifact_type_design_systems_enabled": "Create Design systems",
    "artifact_type_docs_enabled": "Create Claude Docs",
    "artifact_type_motion_enabled": "Create Motion",
    "artifact_type_dashboards_enabled": "Create Dashboards",
    "claude_ai_chat_org_sharing_enabled": "Share a chat with the whole organization",
    "built_in_browser_data_import_enabled": "Import data into the built-in browser",
}
```

**One row per Artifact type.** Slides, Design, Design systems, Claude Docs, Motion and Dashboards are among Anthropic's built-in Artifact types. Each has its own organization setting that lets members create it, so we do not merge them into a single "Artifacts" label.

**A qualifier on Design.** The label for `artifact_type_design_enabled` carries "(Artifact type)" because this setting is separate from the Claude Design setting, and an unqualified "Design" would invite readers to confuse the two.

**An explicit audience for chat sharing.** The type `claude_ai_chat_org_sharing_enabled`, whose object name is `ClaudeAIChatOrgSharingEnabled`, tracks the Claude.ai setting that lets members share a chat with everyone in the organization. The label names that audience.

**A tooltip for browser import.** The type `built_in_browser_data_import_enabled` tracks the setting that lets members import cookies and site data from other browsers into the Claude desktop app's built-in browser. The tooltip spells out both what is imported and which app receives it.

Lookups use exact string matches, and a type without a label is displayed as received.